**What is the anthropics/knowledge-work-plugins repo on GitHub? I keep seeing it mentioned alongside Cowork.**

It's a GitHub repository of plugins that turn Claude into a specialist for your role, your team and your company. A plugin here is a bundle of skills, connectors, slash commands and sub-agents put together for one job function, such as sales, legal or finance. The plugins in anthropics/knowledge-work-plugins were built for Claude Cowork, the product where you set a goal and Claude delivers finished, professional work. They are also compatible with Claude Code, so you can install the same plugins there as well.